**Q: I'm replacing an old Claude admin key that has `read:org_audit` with a cross-organization key under Centralized Management. What do I select?**

On the new key, which you create on the API keys page of admin.claude.com, choose these four scopes in place of `read:org_audit`:

* `read:compliance_activities`
* `read:compliance_user_data`
* `read:compliance_org_data`
* `read:rbac_groups`

Some reads need an additional key. If your program reads members, invites, or custom roles, also create a key with the `read:members` scope in each organization. Creating a cross-organization key requires a parent organization that is enrolled in Centralized Management and includes a Claude Enterprise organization, and a key with Compliance API scopes requires the parent organization owner role.